A developer of a spreadsheet formula assistant wants to rein in how much Claude reasons before replying. He adds a fixed token allowance to his request's `thinking` settings, and the Claude API refuses it with a 400 `invalid_request_error`:

```text
thinking.adaptive.budget_tokens: Extra inputs are not permitted
```

His request uses adaptive thinking, the mode in which Claude skips thinking on requests that it can answer directly. This mode accepts no token budget, so `budget_tokens` counts as an extra input.

He deletes `budget_tokens` and sets effort in its place. Effort is the setting to lower when requests don't need much reasoning and to raise when they need more. To check the result, he compares `usage.output_tokens_details.thinking_tokens` before and after changing the effort level.